GitHub Actions is the Claude Code integration that runs Claude in your CI pipeline on repository events. It is a different feature from the GitHub trigger on a cloud scheduled task (formerly a routine, in research preview). That trigger also responds to repository events, such as pull requests or releases, but the task executes on Anthropic-managed cloud infrastructure, or on your organization's self-hosted environment when routed there.